**Is there a separate compatibility list of agent and advisor models for Managed Agents, or can I reuse what I know from the Messages API?**

Reuse it. The pairs that Claude Managed Agents (beta) accepts mirror the executor-advisor table of the Messages API advisor tool, `advisor_20260301`. In that table the executor is the model doing the work and the advisor is the one giving guidance. For a Managed Agent, the executor corresponds to the agent's own `model`, and the advisor corresponds to the `model` field of the `advisor` member in the `multiagent` block. One example of a valid pair is an agent on `claude-sonnet-5-6` advised by `claude-opus-5-6`. An invalid pair is rejected with a 400 when you save the agent.